**A pairing session about an invoice-parsing bot**

Lena wanted to move her invoice parser to Claude Sonnet 5.6 (`claude-sonnet-5-6`), and Omar began by asking why. She said she had followed Claude Platform's "Choosing the right model" guide, at https://platform.claude.com/docs/en/about-claude/models/choosing-a-model, and weighed capabilities, speed, and cost. A well-scoped job fit a model rated Fast and priced at $2 input and $10 output per million tokens.

Omar scrolled through her request builder. "You require a call to your extraction tool on every request. That is forced tool use, and Claude Sonnet 5.6 can reject it with a 400 error."

"My fallback writes the first characters of the assistant's answer," Lena said.

"That one is prefill, which can return a 400 too. So can sampling parameters, the settings that shape token selection. The migration guide for this model has a 'Request requirements' section on these."

Next he found a function that corrected vendor names in old messages. Lena confirmed that the bot resends Claude's thinking blocks, which hold its reasoning from prior turns. Omar explained that changing earlier turns while returning those blocks can produce a 400 on Claude Sonnet 5.6, and he opened the "Preserved thinking" page (https://platform.claude.com/docs/en/build-with-claude/preserved-thinking) to show her the explanation.

Before touching anything, Lena asked Claude for a read-only list of likely breakages:

```text
/claude-api list what breaks moving to claude-sonnet-5-6. Don’t edit code.
```